**Does `cache_control={"type": "ephemeral"}` at the top level guarantee caching from turn one of a Claude message thread?**

It doesn't. On a message thread (the beta Claude API feature, header `message-threads-2026-08-12`, that lets continue requests send only new messages), the top-level `cache_control` asks for prompt caching on each turn. Caching begins only once the full conversation, counted together with `system` and `tools`, reaches the minimum cacheable length. The comparison uses the whole conversation, not just the small continue request you upload. A short greeting with a one-line system prompt can therefore go uncached until later turns make the conversation long enough. Keep sending the same top-level value on every request from the start: it is a fixed field, and a different value returns a 400 error with the code `thread_fingerprint_mismatch`.